**We use Claude Platform on AWS. Do I still post to api.anthropic.com to add an external key?**

No, the host is different. On Claude Platform on AWS, Create External Key, the call that registers a KMS key config for your organization, is a POST to:

```
https://aws-external-anthropic.$AWS_REGION.api.aws/v1/organizations/external_keys
```

`$AWS_REGION` is a variable that you fill in with your AWS region. The path `/v1/organizations/external_keys` matches the one used on `api.anthropic.com`, so only the base URL moves. Changing the host alone isn't enough, though: requests to this address are signed with AWS SigV4 rather than sent with a Bearer API key. This platform also rejects alias ARNs in `kms_arn`, and your organization's own key must be single-Region.